When a Claude Managed Agents session on Amazon Bedrock has had its work halted by its spend ceiling, no extra client event is needed to get it going again. Changing the ceiling is enough, because the stopped work restarts as a result of that change. The change is made with the `budget` body parameter of the beta Update Session endpoint, `POST /anthropic/v1/sessions/{session_id}`, as long as the session has not been terminated.